**Questions and answers on the tools in the Litera connector for Claude**

*How are the tools named?*
Each name has a prefix, a double underscore, and an action. The prefixes are `litera__`, `compare__`, `foundation__`, `foundation365__`, `foundation_finance__`, and `foundation_scoping__`.

*Which tools have the `litera__` and `compare__` prefixes?*
They are `litera__upload_document`, `compare__compare_documents`, and `compare__perform_redline_summarization`.

*What does a comparison involve for the user?*
The user uploads two or more versions of a document and asks Claude for a comparison. The result is a redline, meaning a markup of the changes, along with a link for reviewing it in the Litera viewer. A Practice of Law Pro or Advanced license is required.

*Which tools start with `foundation__`?*
Four end in `by_id`: `foundation__get_client_by_id`, `foundation__get_matter_by_id`, `foundation__get_packet_by_id`, and `foundation__get_person_by_id`. The other two are `foundation__nl_search` and `foundation__get_table`.

*What about Foundation 365 and Foundation Finance?*
Their prefixes appear on `foundation365__list_clients`, `foundation365__search_matters`, and `foundation_finance__search_foundation_finance`.

*Which group is the largest?*
Foundation Scoping has the most, with ten tools. After the prefix `foundation_scoping__` come `client_search`, `matter_search`, `get_nomenclatures`, `budget_search`, `budget_get_warnings`, `budget_get_total_realised_value`, `budget_get_summary`, `budget_get_progress`, `budget_get_details`, and `budget_get_categories`.

*Are any names easy to confuse?*
Matter search appears under two prefixes with different word order: `foundation365__search_matters` and `foundation_scoping__matter_search`. The word "realised" in `budget_get_total_realised_value` is spelled with an s.